**Briefing: the notify-templates skill in the StockPilot workshop**

**What it is.** The notify-templates skill supplies fixed-format templates for Slack alerts, supplier emails and escalations. It belongs to StockPilot, an inventory-management agent that participants decompose in "Compose multi-agent systems with Skills and MCP", Workshop W5 at Code with Claude 2026. The file sits at `agent-decomposition/.claude/skills/notify-templates/SKILL.md` in the anthropics/cwc-workshops repository on GitHub, whose workshop README marks the materials as not maintained and not accepting contributions.

**When it loads.** The skill's description names four kinds of task: "notify", "alert", "email" and "tell ops".

**Where messages usually go.** The `ops` channel is the default audience and receives almost everything. Low-stock alerts, reorder recommendations, cycle-count adjustments and weekly reports all land there. Adding `@here` to an `ops` message is reserved for two conditions: an active or imminent stockout on a top-100 SKU, or a supplier delay that causes a stockout within 7 days.

**How many messages to send.** Under the heading "Batch, don't spam", the skill tells Claude that sweeps and daily checks produce one summary notification, not one per SKU. Claude composes a single message that lists the SKUs it acted on, plus any it deferred, and sends it once at the end. The skill's low-stock alert template is intended for a task about a single SKU.

**How much work a send takes.** The whole job is one read for the data, skipped if Claude already has it, and one append to the outbox file. By the skill's own measure, a notification that takes more than two calls has been over-engineered.